**Runbook review: signing out a member through the Admin API (Claude Enterprise, beta)**

A team drafted this runbook step for an account that may be compromised:

```
POST /v1/organizations/users/{user_id}/sign_out
```

The draft's description reads: "Any admin makes a key and calls this. It locks the user out and stops all their activity, in our organization only."

**Comment 1: the key.** The endpoint is right, and it is the Admin API form of "Sign out everywhere," available in beta on Claude Enterprise. The setup is wrong. The Primary Owner creates the API key, and that key needs the `write:members` scope.

**Comment 2: "locks the user out."** The call ends sign-in sessions right away while leaving the person in the organization, which suits a lost device or a suspected compromise. The member can sign back in immediately afterward. If the aim is to keep them out, add a step that removes them from the organization or from the identity provider.

**Comment 3: "stops all their activity."** Sessions end on all devices, trusted devices are revoked, and Claude Code and Claude Desktop sessions authorized for the organization must sign in again on next use. Scheduled Claude Code routines keep running, however, and computers connected to Cowork aren't unlinked. List both exceptions in the runbook.

**Comment 4: "in our organization only."** Sessions and trusted devices belong to the person's account. The member is therefore also signed out of any other organization or individual plan they use, and the description should say so.